**`linked_billing_required`**

`linked_billing_required` is a refusal code of the Claude API in Linked billing, the beta feature that lets a Claude Platform OAuth app bill requests to a customer's Claude organization. It applies to an organization that Anthropic has limited to billing customers. When such an organization tries to pay for a request itself, either by omitting `billing_policy` or by setting `bill_to` to `"self"`, the API refuses the request with this code. On `/v1/messages`, the code appears in `error.details.error_code`.